Suppose a PDF is needed by a Claude API application for only a day. The Files API lets the upload itself carry an expiry, and in Java this takes one extra builder call between choosing the file and calling `build()`. With Anthropic Java SDK 2.56.0 or later and no beta header, that call passes a long number of seconds to `expiresInSeconds`.

```java
import com.anthropic.models.files.FileUploadParams;
import java.nio.file.Paths;

client.files().upload(
    FileUploadParams.builder()
        .file(Paths.get("/path/to/doc.pdf"))
        .expiresInSeconds(86400L)
        .build());
```